**`thinking-binding-controls-2026-08-01` plus `"error"`: a 400 on every model**

`thinking-binding-controls-2026-08-01` is a Claude API beta value for the `anthropic-beta` header. Send it on every request alongside this setting, and a thinking block that fails the prefix check (content before the block changed) produces a 400 error on every model:

```json
{
  "thinking": {
    "type": "adaptive",
    "block_binding": {
      "prefix_mismatch_behavior": "error"
    }
  }
}
```

Leave the header off and the model might let failing blocks through without complaint. A test run that passes under those conditions proves nothing about your code.